**Q: I'm new to the traces that Claude for M365 sends to our OpenTelemetry collector. Which span stands for a call to the model, and does every call get one?**

Look for `agent.stream`. The add-in for Excel, PowerPoint, Word, and Outlook creates one per model API call of the main conversation. It has SpanKind `CLIENT` and is a child of `agent.query`, the root span for a user turn.

Not every model request appears this way. Requests that tools make by themselves get an `agent.subagent_stream` span instead. Some others, such as the check of a memory before it is saved, have no span at all.

Custom collectors are available to Claude Enterprise organizations and to direct-provider deployments on Amazon Bedrock, Google Cloud Vertex AI, Microsoft Foundry, or an LLM gateway.